Overnight, a museum's digitization tool loops through thousands of catalogue entries and asks Claude to rewrite each description, one call after another. Nobody reads the output until morning. The developer maintains a home-made queue to keep track of which entries are finished.

Batch processing on the Claude API fits work that is submitted in bulk and collected later. It has its own endpoints and its own request format, so the change involves more than running the existing loop differently. The developer packages the entries in the batch request format and submits them to the batch endpoints. The client then polls, meaning that it checks back repeatedly, to get the results.

The endpoints, the request format and the polling procedure are described at `https://platform.claude.com/docs/en/build-with-claude/batch-processing.md`.